Reviewing changed code, not the whole codebase, is how the authors of Anthropic's `pr-review-toolkit` plugin advise users to avoid over-using its review agents. Their other tips concern timing and order. The agents should run before a pull request is created rather than after it, and again once fixes are made, to verify them. Because findings arrive prioritized, critical issues should be handled first. For a focused review, the PR Review Toolkit README suggests naming specific agents.